**Quick kubectl one-liner to see what OIDC issuer my cluster uses? Setting up Claude API federation.**

Read the cluster's OIDC discovery document and pull out the `issuer` field:

```bash
kubectl get --raw /.well-known/openid-configuration | jq -r .issuer
```

The printed URL is the issuer for Claude API Workload Identity Federation on a self-managed Kubernetes cluster, where the API server signs projected service account tokens for pods and acts as the OIDC issuer. You enter it as the `issuer_url` when you register the federation issuer. On kubeadm clusters the result is typically `https://kubernetes.default.svc.cluster.local`. If the cluster runs SPIRE, the issuer is the SPIRE OIDC Discovery Provider rather than the API server.